A museum's collections assistant needs visitors' browsers to sign in at the familiar address, while server-to-server token requests take a private path around an IP allowlist. The developer has added an `auth` proxy route but is unsure which URLs to advertise.

For MCP tunnels on Claude Platform (research preview), the answer is split-endpoint discovery metadata. The authorization server's `/.well-known/oauth-authorization-server` response should look like this:

```json
{
  "issuer": "https://auth.<tunnel-domain>",
  "authorization_endpoint": "https://<your-allowlisted-host>/authorize",
  "token_endpoint": "https://auth.<tunnel-domain>/token",
  "registration_endpoint": "https://auth.<tunnel-domain>/register",
  "code_challenge_methods_supported": ["S256"]
}
```

Only `authorization_endpoint` uses the existing allowlisted hostname, since the browser is what requests it. The issuer, token endpoint and registration endpoint all sit on the tunnel host, where Anthropic's back end reaches them. The example also lists `S256` as the supported code challenge method.